During a cleanup of inactive users, a game studio's administrator removed a narrative designer by mistake. She added him back to the studio's Claude Enterprise organization with the same email address that afternoon, but his worldbuilding project is missing. He asks whether someone senior can move it back to him.

Nobody can. In a Claude Team or Enterprise organization, there is no way to restore or transfer a removed member's previous projects, or the chats associated with them, to that member's account after re-adding with the same email.

What the organization's Primary Owner can do is export the member's project data and chats. Custom data retention settings may affect that export. The designer asks the Primary Owner to run one so that the studio has the material.